**Two Claude offerings on Google Cloud. Same SDK tracing on both?**

*Procurement asked me whether "Anthropic managed" or "Google managed" matters for observability. We plan to use Managed Agents later this year.*

It matters for your plan. Claude Models on Google Cloud (Anthropic managed) supports OpenTelemetry tracing in the Anthropic SDK for two APIs: the Messages API and Managed Agents. Claude Models on Google Cloud (Google managed) lists support for the Messages API only. For Messages API calls there is no gap, since both offerings make SDK tracing available on all models. The difference shows up when you want the SDK to emit spans for Managed Agents, such as the events that your code sends to a session. Of the two Google Cloud offerings, only the Anthropic managed one lists that support.